Lucia Estrada is an Owner for her organization's Code Review setup. Most of her repositories need an ordinary review, a documentation repo needs only a light pass, and the payments service deserves the most thorough one. She wants each treated accordingly.

The Claude Code 2.1.304 changelog added review levels to Code Review. There are three: Quick, Standard and Deep, with Standard as the default. Owners choose one level for the organization and can give individual repositories their own level. Lucia can leave the organization on Standard, set the documentation repository to Quick, and set the payments service to Deep. Repositories she doesn't set individually use the level chosen for the organization.